A cloud administrator at a university is preparing a Microsoft Entra ID app registration for Claude Desktop on 3P. He has granted the API permissions and wonders where a client secret fits, given that staff will sign in from the operating system's account picker.

Sign-in through the OS identity broker, the built-in Microsoft sign-in component on Windows and macOS, sends token requests that carry no client secret. For that reason Entra ID needs public client flows allowed. In the app registration that the feature signs in against, he opens **Authentication** and sets **Allow public client flows** to **Yes**. The control is on the **Settings** tab under **Web and SPA settings**, and older versions of the portal place it under **Advanced settings**. This change comes in addition to any API permissions that the feature needs and to the broker redirect URIs.